When a turn switches from answering one user message to answering a different one, the first reply after the switch identifies the message now being answered. The Claude Agent SDK for TypeScript introduced this behavior in release 0.3.265, replacing the earlier rule of marking a single reply frame per turn. Code that assumes one marker for each turn does not fit 0.3.265 and later. The marker in question is the `user_message_uuid` field.